**Telling apart the outcomes of an onboarding role picker in the TypeScript Agent SDK**

A user shown a role picker can choose a chip or type a role, close the picker, or approve the call without selecting anything. Each outcome produces a different object:

```typescript
{ role: "..." }       // picked a role chip or typed a role
{ dismissed: true }   // closed the picker
{}                    // approved the call, no role picked
```

An empty object is therefore not a dismissal, and code should handle it as a third case. These shapes come from the `ShowOnboardingRolePicker` tool, whose output the TypeScript Agent SDK types as `ShowOnboardingRolePickerOutput`.